The SDK span is the middle layer when Claude API tracing is joined to an application's OpenTelemetry trace. It is created by the Anthropic SDK for a call, it contains the API span from the Claude API, and it is itself contained by your span when the call is made from inside that span. In TypeScript, nesting under your span relies on a registered context manager, and the SDK sends its `traceparent` and `baggage` headers through the registered propagator.

```typescript
await tracer.startActiveSpan("summarize_issues", async (span) => {
  try {
    // Anthropic SDK call goes here
  } finally {
    span.end();
  }
});
```